Effective dates, EEOC guidance, harmonized standards, Colorado AI Act provisions, NYC DCWP rules, regulator guidance, specific delegated or implementing acts and anything from after 2023 share one treatment when Claude cites them from model knowledge in an AI impact assessment. They are regarded as real references that still need checking. Anthropic's aia-generation skill, in the claude-for-legal AI governance plugin (ai-governance-legal), marks them with the `[verify]` tag.